# Decision guide: should this task go to Claude Chat or Claude Cowork?

Claude can be used in Chat, a turn-by-turn conversation, or in Cowork, where a whole job is handed off and reviewed afterward. Three questions usually settle the choice.

**1. Do you know what the end product is?**
If you are still figuring out what you want, and a few rounds of back-and-forth will get you there, use Chat. If you can name the deliverable, Cowork is the candidate.

**2. How much material and how many steps are involved?**
Chat fits work that is light on context, with no spread of files or sources to draw on. Cowork fits work that has several steps, pulls from several sources or runs for a long time.

**3. Does the work touch your files or tools?**
When it does and the deliverable is clear, choose Cowork.

| Request | Better fit |
|---|---|
| A single quick question | Chat |
| A thought partner while you reason through a problem | Chat |
| A document to be produced | Cowork |
| A spreadsheet built from a folder of inputs | Cowork |
| Research gathered from several places | Cowork |
| An action to be taken in your browser | Cowork |

Convenience also counts in Chat's favor for small requests. It starts at once and is offered in the Claude apps on the web, on mobile and in the desktop app. Through Memory, the feature that carries knowledge of you from one conversation to the next, it remembers you in later chats.